Reviewing an infrastructure pull request for a theater's subtitle generator, a colleague spots the same key ID pasted in two places: once for the storage bucket and once as the key for the Claude workspace. That setup should be changed. A Claude Platform workspace that combines customer-owned storage (the company's own bucket) with a customer-managed key (CMEK) has two separate keys, and the same key must not serve both roles. The bucket's key is created with the bucket, at the time the bucket and roles are created, and it encrypts the bucket. The customer-managed key is created in AWS KMS, Google Cloud KMS, or Azure Key Vault, and it encrypts the data. Only the customer-managed key gets attached to the workspace. The fix is to create a distinct key for that purpose before attaching, since attachment is permanent.